**Q: I assumed Anthropic's nonprofit admin webinar on data handling is only useful for Enterprise customers. True?**

No. "Claude for Nonprofits: An Admin's Guide to Data Handling and AI Policy" covers both Team and Enterprise, and at every step it says whether that step applies to Team, to Enterprise, or to both. The session is a live walkthrough of a Claude Academy tutorial titled "Claude for Nonprofits: Data handling and your AI use policy." An admin on Team can therefore follow along and tell which steps are relevant to their organization. One topic is limited to Enterprise: HIPAA-readiness, which the webinar says applies there only.